Customers of a garden-planning service report odd planting advice, and the dashboard shows only that those calls to Claude finished. The on-call engineer wants to read what was asked and answered, then turn the bad cases into tests.

Full content is the OpenTelemetry content mode for this job. It is called `content` in the Anthropic SDK and gives the most visibility on the Claude API. Spans, the steps that make up a trace, then include model prompts and responses along with everything from the default Metadata only mode. She can read whole conversations, see why a run failed or dragged, and build evals from real traces.

She selects it when configuring the SDK or adding a destination in the Claude Console. The observability platform keeps this content under its own access and retention settings, so she should confirm that those settings meet her organization's requirements.